**If I set the budget amount to "500", does everything halt at exactly $5?**

The amount is in cents, so "500" does mean $5, but the list cost can end up higher in a Claude Managed Agents session with async tools. At the `budget`, new calls don't run. Work already under way isn't all cut off, though: scripts that the agent has open, and their open calls, can continue. A call that you allow still runs as well. Either can carry the list cost past the cap.

Decide on the `budget` up front and set it when you create the session, because a session created without one can't have it added later.